**If we turn on Litera for Claude, won't every lawyer be able to pull up every client and matter in the firm?**

No. Litera describes its Claude connector as built for firm governance, and results are limited to what the signed-in user is authorized to see. A lawyer asking Claude about clients or matters gets back only information within that lawyer's own authorization. A second control sits with the firm's tenant administrator, who decides both who can use the connector and which of its capabilities are enabled. Turning it on therefore doesn't have to mean giving it to everyone or switching on every feature.